**Sign-in troubleshooting for "Personal account"**

"Personal account" is the option to choose when connecting a personal Microsoft account to Claude's Microsoft 365 connector on Free, Pro, Max or Ultra plans; such an account can't sign in through "Work or school account." If Claude didn't ask which account to connect, Microsoft 365 may already be connected, and switching means disconnecting and connecting again. Other fixes are trying a different browser, disabling ad blockers and privacy extensions that might block authentication popups, and clearing cookies and cache.